`response.content` is Claude's whole reply in Python code that calls the Claude API. A reply is made of pieces called blocks, commonly thinking blocks and text blocks, so storing `response.content` in the conversation history saves every one of them. Here `ask` is an app-defined helper that sends the conversation and saves the reply, and `history` is the conversation's list of messages:

```python
response = ask(history, "Can I still return it?")
response.content  # Claude's whole reply
```